**Q: I assumed an MCP App's UI is an ordinary web page, so I planned to ship separate stylesheet and script files with no extra setup. Is that fine?**

It needs one more step. The UI resource of an MCP App is rendered in a secure iframe with a deny-by-default CSP (Content Security Policy) configuration. If your app has CSS and JS assets, you have to choose one of two approaches:

- Configure CSP for the app.
- Bundle the assets into the HTML itself with a tool like `vite-plugin-singlefile`.

With bundling, the stylesheet and script end up inside one HTML file, and the server returns that file as the UI resource. If you would rather keep separate files, configuring CSP is what makes that possible.